**Where in the Go response are the prompt cache numbers?**

*I looped over `resp.Content` after a Claude call and saw nothing about caching. Am I looking in the wrong place?*

Yes, the numbers live under `Usage`. A Claude Go SDK response has two usage fields that you check to verify prompt cache hits, `resp.Usage.CacheCreationInputTokens` and `resp.Usage.CacheReadInputTokens`:

```go
resp, err := client.Messages.New(context.Background(), params)
if err != nil {
    log.Fatal(err)
}
fmt.Println("cache creation:", resp.Usage.CacheCreationInputTokens)
fmt.Println("cache read:", resp.Usage.CacheReadInputTokens)
```

Here `params` is a `MessageNewParams` that sets a cache marker, either with `CacheControl` on a block such as the last system block or with the top-level `CacheControl` field. Print both values across repeated requests to see the cache being created and read.